**Re-syncing all tracked Managed Agents files**

After editing agent or environment definitions that were applied earlier, there is no need to list their paths again. Anthropic's `ant` CLI (2.18.0 or later) stores resource IDs in `claude-lock.json` when it applies files, so it knows which files are under management. To reconcile that whole tracked set against the Claude API, leave off the file arguments and type only `ant apply`.